A middle school instructional coach, Devon, has one staff meeting to give teachers a first look at working with AI. He has been assembling slides from scattered articles, and the result has no common vocabulary holding it together. He wants opening material that welcomes newcomers and gives everyone a shared framework.

The early part of "AI Fluency for pK–12 Educators," a course on Claude Academy, is titled "Introduction and AI Fluency framework." It holds three lessons in this order: "Welcome to AI Fluency for educators," "The 4D Framework" and "Explore!" Devon can open the course on Claude Academy and point his staff to those three lessons as their starting assignment. "Explore!" is lesson 4 of the course's 10, is listed at 1 minute, and comes directly after "The 4D Framework." The lesson after it, "AI capabilities and limitations," begins the next part of the course.